**Q: I wrote my own MCP implementation. I assumed the conformance suite was only for the official SDKs. Can I use it?**

You can. SEP-2484 (created 2026-03-27) states that the Model Context Protocol conformance suite, the set of executable scenarios that check an implementation against the specification's normative requirements, is not limited to official SDKs. An official SDK, an SDK built by the community and a custom deployment are all allowed to run it, and each may report the compliance percentage it gets. The scope limits in SEP-2484 decide which proposals have to supply tests before reaching `Final`; they place no limit on who runs the suite.